Rosa manages an engineering budget and is wary of a proposal to send an entire source file to Claude again for every small piece of that file. She asks for evidence that the repeated text will not dominate the bill.

Prompt caching is the relevant feature, because it lets the full file be written to a cache once and read back for later chunks. The Claude Cookbook guide "Enhancing RAG with Contextual Retrieval" (September 13, 2024) reported that 70-80% of input tokens were read from cache when it contextualized its 737-chunk codebase dataset. That reduced an ingestion job of about $15 to about $3. Those figures belong to that dataset and date, and the price of a cache read differs by model. Rosa's team can measure its own share, since the guide's Python `ContextualVectorDB` class totals `cache_read_input_tokens` and `cache_creation_input_tokens` across all requests.